For one kind of data, disabling Anthropic's Compliance API in a Claude Enterprise organization means that content is never collected at all, as opposed to being hidden for a while. A user can run a session during the off period, and its transcript content goes uncaptured with no later way to get it. This is how local session transcripts behave. Turning the **Compliance API** toggle on again restarts capture going forward and leaves the earlier stretch empty.